`memories.create` is the SDK method for CreateMemory in Claude Managed Agents (beta). It creates a memory, a text document of up to 100KB, at a `path` in a memory store (workspace-scoped memory that persists across sessions). When another memory already occupies that path, the response is a `409` with `memory_path_conflict_error`, and it includes `conflicting_memory_id`. The underlying request is:

```http
POST /v1/memory_stores/{memory_store_id}/memories
anthropic-beta: agent-memory-2026-07-22
```